**Q: Writing an internal guideline for our team. Is there a short decision rule for picking among the Claude Managed Agents multiagent options?**

Yes, and it fits in three questions.

1. Should a single agent do the job, with an advisor model's judgment at key moments such as planning or a final review? Give the session an advisor, a model that the agent consults for guidance.
2. Will the agent need to follow up after a helper reports, or call specialists you list with their own system prompts and tools? Delegate to subagents.
3. Otherwise, does the job need more than one agent? Dynamic workflows, programs the agent writes to run many agents in the background, fit most such work.

Add two notes to the guideline: multiagent orchestration is in beta, and Amazon Bedrock has no advisor models and takes only the `coordinator` type.